An unreachable admin panel on the Agent Battle event server (anthropics/cwc-workshops) is what a host gets after setting the participants' shared secret, `WORKSHOP_KEY`, without setting a facilitator key. In that case the server makes up an ephemeral key that nobody can guess, and it does not substitute the workshop key. The remedy is to set explicitly the required variable that guards `/admin` and `/api/admin/*`, keeping it private and distinct from the workshop key. That variable is `ADMIN_KEY`.